Piano teachers on a music lesson site want a button that turns their picture on and off, and a way to change from the face camera to a second one pointed at the keys. The site's programmer uses the Zoom Video SDK for Web, where three methods on the media stream cover these needs.

```javascript
// Start/stop own camera
await stream.startVideo();
await stream.stopVideo();

// Switch camera
await stream.switchCamera(deviceId);
```

`startVideo()` starts the user's own camera and `stopVideo()` stops it. `switchCamera(deviceId)` changes to another camera, named by its device ID. The `stream` object comes from `client.getMediaStream()`, which may be called only after `client.join()` has completed. Each method is called with `await`, since the Zoom plugin's guide says that all operations in this SDK are async.